Passing a quarterly or annual timeframe to a planning-platform pull would suggest a lookback that doesn't exist, since a platform such as MoneyGuide is read for the household's current plan only. For that reason the instructions handed to the subagent say outright that there is no review window, rather than carrying a blank or the review period. This is how the plan snapshot is requested in `/pre-meeting`, the meeting-prep skill in Anthropic's Claude for Financial Advisors plugin.